# Field names for Java, PHP, C# and Go developers on Claude Sonnet 5.6

Several Messages API settings that matter on Claude Sonnet 5.6 are spelled differently in the Java, PHP, C# and Go SDKs than in raw JSON.

| JSON | Java, PHP | C#, Go |
|---|---|---|
| `tool_choice` | `toolChoice` | `ToolChoice` |
| `max_tokens` | `maxTokens` | `MaxTokens` |
| `prefix_mismatch_behavior` | `prefixMismatchBehavior` | `PrefixMismatchBehavior` |
| `input_transformations` | `inputTransformations` | `InputTransformations` |

**Tool choice.** The types `any` and `tool` force a tool call, and Claude Sonnet 5.6 refuses both with a 400 error, on the token counting endpoint as well as on message requests:

```text
tool_choice: type "tool" and "any" are not supported for this model.
```

Look for these types in code written for Claude Sonnet 5, Sonnet 4.6, Sonnet 4.5, Sonnet 4, Haiku 5.5 or Haiku 4.5.

**Output limit.** With structured outputs or strict tool use, which both hold the model's output to a schema, a Claude Sonnet 5.6 response can spend more output tokens than it hands back. Estimate the output with thinking included, then set the limit to roughly twice that number.

**Mismatch behavior.** When a request to Claude Sonnet 5.6 returns a thinking block, the API checks that the system prompt, tools and messages before it are unchanged, and by default an edit produces a 400 error. For an edit that you can't avoid, send the `thinking-binding-controls-2026-08-01` beta header and this `thinking` object on each request until the conversation is over:

```json
"thinking": {
  "type": "adaptive",
  "block_binding": { "prefix_mismatch_behavior": "drop_block" }
}
```

Use it only as a temporary measure, since removing blocks can increase output tokens.

**Transformations.** This one is a response field. It is an array at the top level of the response, and it names the failing thinking blocks that `"drop_block"` caused the API to remove.